Prioritizing accounts automatically, personalizing outreach, informing messaging and uncovering market trends are the team uses claimed for one plugin on the Claude marketplace. Its listing says these uses put buyer data to work, and it calls that data "trusted, first-party." The plugin in question is the G2 MCP server, which connects AI workflows to insights from the G2 platform.